Bundled files in an Agent Skill on Claude Platform are the extra guides, schemas and scripts stored beside the Skill's main instruction file, `SKILL.md`. Claude accesses them only when they are referenced. If the instructions in `SKILL.md` point to another file, such as `FORMS.md` or a database schema, Claude issues further bash commands to read it, on top of the command that opened `SKILL.md` itself.